`block.text().stream()`, placed inside `flatMap`, is the step that keeps only the text blocks of a Claude API response in the Anthropic Java SDK. The input is `response.content().stream()`, the content blocks of a `Message` returned by `client.messages().create(params)`. Each block that remains has its own `text()` method, which gives the string to print.

```java
response.content().stream()
    .flatMap(block -> block.text().stream())
    .forEach(textBlock -> System.out.println(textBlock.text()));
```